A fitness instructor, Tamsin, teaches through a web app built on the Zoom Video SDK. At the start of class her app tells every participant's screen which workout to display. She reports a bug to her developer: people who turn up ten minutes late see nothing.

The developer sends that instruction over the command channel, the SDK's way of exchanging custom data between participants in a session. The behavior Tamsin sees is how the channel works. The Zoom plugin's Web example, in Anthropic's knowledge-work-plugins repository, notes: "Commands are not persisted - late joiners won't receive previous commands."

No history is kept for a newcomer to catch up from, so a command sent before someone joined never reaches that person. For a latecomer to get the workout over this channel, the app has to send it after that person has joined, for example with `cmdClient.send(message, userId)`.